# How artifact work is metered on Claude Team and Enterprise plans

An artifact is something a user creates with Claude and can publish or share, such as a design, a slide deck, or a doc. Artifacts have no meter of their own. The work counts toward each user's existing usage limits, which are shared with the rest of Claude, Claude Code included. An admin who turns artifacts on therefore has no separate allowance to provision.

The plan type decides where the usage lands. On Team plans and seat-based Enterprise plans, it draws from each user's seat usage limits, including session and weekly limits. A person who spends a morning on a deck is drawing on the same limits as their chats and their Claude Code sessions. When some users need more, admins can purchase usage credits for them.

Usage-based Enterprise plans bill artifact work from the organization's consumption at standard API rates. Spend limits at the organization, group, and per-user levels all apply.

It helps to know which surfaces offer artifacts. They are available in Claude on the web, in Claude on desktop, and in Claude Code. Standalone Claude Design is at claude.ai/design until it closes. The mobile apps, Claude for iOS and Claude for Android, let users ask for an artifact, view the result, and edit docs, decks, designs, and sheets. Third-party cloud platforms don't offer artifacts.